A Claude API request that uses the advisor tool (beta) has two `model` fields. The top-level `model` on the request selects the executor, the faster, lower-cost model that generates most tokens. The `model` inside the advisor tool definition selects the advisor, the higher-intelligence model consulted for planning. The definition below makes `claude-opus-5-6` the advisor, and a request with a top-level `model` of `claude-sonnet-5` would make that model the executor.

```json
{
  "type": "advisor_20260301",
  "name": "advisor",
  "model": "claude-opus-5-6"
}
```